When an answer turns up only in chat or email, comes from one uncorroborated source, or may be a little out of date though probably still valid, Claude is to call it Medium Confidence, with wording like: "Based on [source], this appears to be the case, but I'd recommend confirming with [team/person]." An answer that official or authoritative documentation confirms, that several sources agree on, and that is current is High Confidence. Both definitions come from the `/customer-research` skill in the customer-support plugin of Anthropic's knowledge-work-plugins repository.